**Connectors Directory**

The Connectors Directory is Anthropic's catalog of connectors, which are MCP servers that Claude can use to work with outside apps and services. It is one catalog shared by every Claude product: claude.ai, Claude Desktop, Claude Mobile, Claude Code, and Cowork. A person who moves from claude.ai to Claude Code, or from the desktop app to mobile, is drawing on the same set of listings in each place.